Tomás, a junior developer at a wholesale distributor, is writing his first prompt template for Claude on Amazon Bedrock. The template has a placeholder that gets filled with sales data at run time, and he wants to know how to lay it out so that the inserted text is clearly marked off from everything else.

The basic pattern uses XML tags as delimiters. An opening tag whose name describes the content comes first, the template variable sits on its own line below it, and a closing tag with the same name and a leading slash ends the block:

```
<sales_records>
{sales_records}
</sales_records>
```

When the variable is replaced with real data, the tags stay around it. The name `sales_records` tells Claude what the enclosed text is, and the pair shows where that text starts and stops.